**Q: Could someone lay out which environment work-item routes belong to which IAM action on Claude Platform on AWS? The `/work` paths all look alike to me.**

Two AWS IAM actions divide them. `GetEnvironment` covers viewing:

```text
GET /v1/environments/{id}
GET /v1/environments/{id}/work
GET /v1/environments/{id}/work/{work_id}
GET /v1/environments/{id}/work/stats
```

`ProcessEnvironmentWork` covers what a self-hosted sandbox worker does with work items:

```text
GET  /v1/environments/{id}/work/poll
POST /v1/environments/{id}/work/{work_id}
POST /v1/environments/{id}/work/{work_id}/ack
POST /v1/environments/{id}/work/{work_id}/heartbeat
POST /v1/environments/{id}/work/{work_id}/stop
```

Notice two details. The `/work/poll` route is a GET, yet it needs `ProcessEnvironmentWork`. And `/work/{work_id}` appears in both lists: reading it with GET takes `GetEnvironment`, while sending it a POST takes `ProcessEnvironmentWork`. Both action names carry the `aws-external-anthropic:` prefix in a policy.